Get Connector Usage, `GET /v1/organizations/analytics/connectors`, is a beta organization analytics endpoint of the Claude API. It accepts an optional `anthropic-version` header and responds with a `data` array of `BetaAnalyticsConnectorActivity` rows, each carrying the usage metrics of one connector. The endpoint is available to organizations on a Claude Enterprise plan, and the API key must have the `read:analytics` scope.

```bash
curl https://api.anthropic.com/v1/organizations/analytics/connectors \
    -H 'anthropic-version: 2026-10-21' \
    -H "Authorization: Bearer $ANTHROPIC_API_KEY"
```